**Continue with Claude**

**Continue with Claude** is the option in a dialog box that Claude shows when a person adds a developer's connector from the Connectors Directory or from a chat suggestion. It lets someone who has no account with the developer's application sign up for one using Claude, as part of adding the connector. The option belongs to signing in with Claude, a Beta Service whose behavior can change.